An internal address like `http://docs-mcp.internal:8080` becomes available to Claude at `docs.<your-tunnel-domain>` once you give it a name in the Helm values for Claude Platform MCP tunnels (research preview). The mapping belongs under `gateway.config.routes`:

```yaml
gateway:
  config:
    routes:
      docs: http://docs-mcp.internal:8080
```

One caution applies when the target is an in-cluster Service. Certain managed Kubernetes distributions place the Service CIDR outside the standard private ranges, and upstream IP validation may then call for `gateway.config.upstream.allowed_ips` as well.